**`store.model_request_retention_days`: what zero removes and what it spares**

`store.model_request_retention_days` accepts `0` to switch off the records that a self-hosted Claude Managed Agents server keeps of each model reply. With that value, new records stop, and the existing ones are deleted from your database for good, usually within 2 hours of the last restart. Two limits come with it. Database backups aren't cleaned and keep their copies of the records. The server also loses its means of finding the session behind a given reply.